How can a supervising attorney trust that the contract language quoted in a review grid really appears in the contracts? The `/tabular-review` skill in the corporate-legal plugin (anthropics/claude-for-legal) stores a `quote`, the exact supporting text, and a `location`, such as a section number or page, with each cell. In its normalization step it has Claude spot-check these. Claude re-opens the original document at the cited `location` and compares the stored `quote` character-for-character against the text there. The check covers `verbatim` columns, whose answers are copied text, and also the companion quotes attached to every other column. The sample is random and takes at least 3–5 rows per column or 10% of rows, whichever is larger. In a 200-row table, that means at least 20 rows per column.